A 3.3x increase in how long Claude works on a single prompt, more than 40% additional model calls for each prompt, and 68% fewer interruptions: these shifts happened even though developers were sending roughly the same number of prompts per session. The numbers come from aggregate data that Anthropic pulled on how developers used Claude Code between March and September 2026, and Anthropic cited them when explaining the pricing and design of Claude Opus 5.5.